**Q: My users ask about libraries released in late summer 2026. Which current Claude models are likely to know about that period?**

Look at the reliable knowledge cutoff, the date through which a model's knowledge is most extensive and reliable. Claude Opus 5.6 and Claude Sonnet 5.6 reach October 2026, the latest in the current lineup. Claude Fable 5.2 and Claude Haiku 5.5 stop at June 2026, before the period you care about.

The training data cutoff, which describes the broader range of data used, gives no extra room here. For each of these four models it falls in the same month as the reliable knowledge cutoff: October 2026 for Opus 5.6 and Sonnet 5.6, June 2026 for Fable 5.2 and Haiku 5.5.